**Starting a Claude Code process before the session is known**

A host may want a Claude Code process already running before it knows which folder a session will use or which per-session options it will take. The Claude Agent SDK for TypeScript added alpha support for that pattern in release 0.3.282: launch the process early, then attach the folder and options once the session is known. The two names involved are `prewarm()` and `SpareProcess.claim()`.